Information about models comes back as `ModelInfo` objects in the Anthropic Python SDK. A program that already has a model ID can request one such object through GET `/v1/models/{model_id}`, which is `client.models.retrieve(model_id)`. A program that wants a listing uses GET `/v1/models` and receives a `SyncPage[ModelInfo]`, which is what `client.models.list(**params)` does.

```python
one_model = client.models.retrieve(model_id)  # GET /v1/models/{model_id}
model_page = client.models.list(**params)     # GET /v1/models
```